# Managing long conversations with Claude on Amazon Bedrock

A long conversation on Amazon Bedrock's `bedrock-runtime` endpoint raises three questions: how much fits, how to summarize it, and how to change Claude's effort along the way.

**How much fits.** The context window depends on the model.

| Models on `bedrock-runtime` | Context window |
|---|---|
| Claude 4.6 and later | 1M tokens |
| Claude Opus 4.5, Claude Opus 4.1, Claude Sonnet 4.5, Claude Haiku 4.5 | 200k tokens |

**How to summarize it.** Compaction on demand is a beta feature in which a request asks for a summary and gets back one content block of type `compaction`. It runs on supported models through the InvokeModel API; the Converse API is not an option. Its beta name is `compact-2026-09-04`. Sending it once is not enough, because each subsequent request containing the `compaction` block needs it too.

**How to change effort.** Per-message effort, also in beta, works inside an InvokeModel request. A message with `role: "system"` sets `output_config.effort`, which changes the effort mid-conversation. Two conditions apply together: the request sends the `mid-conversation-output-config-2026-07-01` beta, and the model supports per-message effort on `bedrock-runtime`.

When one of those conditions is unmet, the request can fail with status 400 and this message:

```
messages.N.output_config: Extra inputs are not permitted
```

`N` stands for the index of the `system` message in the `messages` array, which identifies the entry that carried the rejected field.

The two features have separate beta names and separate lists of supported models. An application that uses both should check its model against each list and send each beta on the requests that need it.